**Which headers does the Claude API's organization cost report need?**

*I'm new to Claude's analytics endpoints and want to pull our cost breakdown. Is there a special header I have to set, or is my key enough?*

A key alone isn't enough. Get Cost By Dimension (`GET /v1/organizations/analytics/cost`) is in beta, so every request must send `analytics-usage-cost-2026-08-24` in the `anthropic-beta` header. The `anthropic-version` header is optional on this endpoint.

```http
GET /v1/organizations/analytics/cost?starting_at=2026-09-01T00:00:00Z
anthropic-beta: analytics-usage-cost-2026-08-24
```

Authenticate with an API key that has the `read:analytics` scope, or with an Admin API key. The endpoint isn't available to organizations with HIPAA readiness enabled, whose API requests return a 400 error.